**Q: On call tonight. The proxy for our Claude Enterprise MCP tunnel printed `tls handshake failed` once, right around a reconnect. Do I wake up the certificate owner?**

Not for a single line. One `tls handshake failed` entry during a reconnect is expected in the proxy's log.

Check how often it appears. When the line repeats for each request, Anthropic is rejecting the proxy's certificate, and that needs a fix. In that case, check whether the certificate authority (CA) is active on the tunnel, whether the route name has an underscore, whether the server certificate expired, and whether a certificate that you supply misses a requirement. If yours is a research preview tunnel, this applies only on release 3.0.0 or later.